The turn span is a unit of OpenTelemetry tracing in Claude Managed Agents, which is in beta under the header `managed-agents-2026-04-01`. In a session with async tools, it records a single period in the `running` status. Its name suggests one span per agent turn, but that match can break. A turn that goes idle at `requires_action` has more than one turn span, because each separate period of `running` gets its own. A dashboard that treats every turn span as a complete turn therefore misreads such a turn.